**Two KMS actions, one Anthropic role**

Only two actions, `kms:Encrypt` and `kms:Decrypt`, appear in the statement that restricts an Anthropic customer-managed encryption key (CMEK) in AWS KMS to named workspaces. They are granted with `"Effect": "Allow"` on `"Resource": "*"`, conditioned on the Anthropic organization ID and the workspaces' compartment IDs. The recipient is this principal:

```json
"Principal": {
  "AWS": "arn:aws:iam::915198916910:role/anthropic-cmek-client-us"
}
```

The statement holding all of this has the `Sid` `AllowAnthropicCMEKCrypto`.